`ant`, Anthropic's CLI, has no method for pausing an agent on a self-hosted Claude Managed Agents server, and the Anthropic SDK lacks one too. Pausing and unpausing are therefore done with plain HTTP requests to the server. This request pauses an agent, using the server API key:

```bash
curl "$ANTHROPIC_BASE_URL/v1/agents/agent_local_011CYm1BLqPXpQRk5khsSXrs/pause" \
  -sS \
  --fail-with-body \
  -X POST \
  -H "x-api-key: $ANTHROPIC_API_KEY" \
  -H "anthropic-version: 2026-10-21" \
  -H "anthropic-beta: managed-agents-2026-04-01"
```